The label `cma-server.sandbox` lets you single out the sandbox containers of a self-hosted Claude Managed Agents Docker Compose stack, meaning the containers in which agents' tools run. Pass it to Docker as a filter:

```bash
docker ps --filter label=cma-server.sandbox
```

If you earlier had the agent run `hostname`, the output includes the container whose name it gave you. When no containers appear, ask the agent for `hostname` once more and rerun the listing while the agent is replying.